Every Monday, Dr. Okafor, a neuroscientist, does three chores. She pastes the same paragraph about her project into a new chat with Claude, skims journal listings for fresh papers, and wonders whether the latest model announcement changes anything for her.

In the Claude Academy course AI Fluency for Scientists (beta), learners build one thing for each of those chores. The first is a workspace where Claude already knows their research, so they stop explaining it. The second is an agent that finds the new papers in their field and reports to them every week. The third is a five-task benchmark, a repeatable test made of tasks they care about, which shows whether a new model is better at their own work. Dr. Okafor builds all three by working through the 40 lessons, most of which are hands-on exercises in Claude.